**Q: I assumed we'd need three separate applications on Claude Platform: one for Enterprise Frontier Safeguards, one for Enterprise Data Controls, and one for the data retention exemption. Is that right?**

One application handles them. On Claude Platform, applying for Enterprise Frontier Safeguards (EFS, in beta) in the Verification Portal, Anthropic's site for program applications, covers Enterprise Data Controls as well.

The exemption comes with a condition. That same application covers a data retention exemption for Covered Models, meaning the models that require data retention, for an organization that already has Legacy zero data retention (Legacy ZDR). So the exemption part is relevant to you if Legacy ZDR is already in place for your organization.